# Runbook: upgrading a Go service and its `ant` scripts

Use this runbook for a repository that holds a Go program calling the Claude API and shell scripts that run the `ant` CLI. The target is API version `2026-10-21`, which the CLI uses from version 2.0.0.

**1. Retire Text Completions.** The legacy Text Completions API no longer exists in the Go SDK or in the CLI, so both halves of the repository are affected. It is also removed from the TypeScript, Java, and Ruby SDKs. Newer models and features don't support it. Rewrite these calls against the Messages API.

**2. Move beta model commands in the scripts.** The `ant models` commands have lost the `--beta` flag, which sends a beta header. The flag works under `ant beta:models`:

```bash
# Old
ant models list --beta "$BETA"

# New
ant beta:models list --beta "$BETA"
```

**3. Move beta model calls in Go.** Neither `ModelGetParams` nor `ModelListParams` has a `Betas` field now. Change the receiver and the params struct together:

```go
// Old
page, err := client.Models.List(ctx, anthropic.ModelListParams{
	Betas: []anthropic.AnthropicBeta{beta},
})

// New
page, err := client.Beta.Models.List(ctx, anthropic.BetaModelListParams{
	Betas: []anthropic.AnthropicBeta{beta},
})
```

**4. Check any TypeScript code in the same repository.** `Anthropic.ModelRetrieveParams` and `Anthropic.ModelListParams` dropped their `betas` property, and the working form is `await client.beta.models.list({ betas: [beta] })`.

**5. Search for leftovers.** Look for `--beta` on lines that start with `ant models`, and for `Betas:` inside the two non-beta Go structs named in step 3.